When Claude proposes something risky while working in PowerPoint, the operation waits until the person approves it. That pause gives the user a chance to read what is about to happen. Careful reading is especially important with externally sourced files such as vendor files or downloaded templates, which may hide instructions aimed at Claude. This safeguard is the confirmation step in the Claude for PowerPoint add-in.